instagram-educational-post is one of the 12 skills in the Instagram Posts Skills - Automations.app plugin, listed in the Claude marketplace on claude.com. Its listed purpose is to design a practical carousel for Instagram in one of four forms: a tutorial, an explainer, a checklist or a set of tips. It does so using credible source material and clear examples.